An interactive slash command in Claude Code that asks several questions has to decide how many to ask and in what sequence. The recommended approach keeps the number down by asking only what is needed, groups related questions, orders them so they flow naturally, builds later ones on earlier answers, and shows progress so users know their place. This advice on commands that use the AskUserQuestion tool is listed as "Flow Design" in the command-development skill, part of Anthropic's plugin-dev plugin.